The Specification Enhancement Proposal (SEP) process of the Model Context Protocol (MCP) project does not cover every change. An ordinary pull request is the route for bug fixes, clarifications, editorial changes, new examples for existing features, tests, and schema fixes that do not change behavior. Amendments to the governance document itself are also outside the SEP process and follow the amendment procedure. Anyone unsure whether a SEP is needed should ask in the MCP Discord first.